`yieldbook_scenario` handles the stress test in `/review-fi-portfolio`, the fixed income portfolio review command of the LSEG Financial Analytics Plugin in Anthropic's anthropics/financial-services repository. In step 5, the command tells Claude to call the tool with seven rate shifts measured in basis points (bp): -200bp, -100bp, -50bp, 0bp, +50bp, +100bp and +200bp. Claude is also to identify the bonds that contribute most to upside risk and to downside risk.